Five minutes is the default cache lifetime for a credential that Claude Code obtains from an `apiKeyHelper` command. Claude Code keeps the command's output, and once that period is over it runs the command again for a new value. Certain failed requests and expired tokens can also cause a rerun. To use an interval other than five minutes, set `CLAUDE_CODE_API_KEY_HELPER_TTL_MS`.